**Planning memo: choosing deployment targets for an app that calls the Claude API**

Our team wants one TypeScript codebase to reach Claude from a backend, an edge function, a web page and a mobile app. The library under consideration is the Anthropic TypeScript SDK, which lets TypeScript and JavaScript programs call the Claude API. It is added with `npm install @anthropic-ai/sdk`, and projects written in TypeScript need version 5.0 or newer to be supported.

| Planned target | Status in the SDK |
|---|---|
| Backend on Node.js | Supported from Node.js 20 LTS onward, for versions that have not reached end of life |
| Backend on Deno or Bun | Supported from Deno v1.28.0 and from Bun 1.0 |
| Edge function | Cloudflare Workers and Vercel Edge Runtime are both supported |
| Nitro server | Supported from v2.6 |
| Test suite | Jest 28 or greater, with the `"node"` environment; `"jsdom"` is not supported at this time |
| Web page | Disabled by default |
| React Native app | Not supported at this time |

The last two rows shape the plan. Browser use is switched off unless it is deliberately enabled, and the reason for that default is to keep API credentials from being exposed. React Native has no support for now. We therefore place every Claude call in the backend or the edge function, and the web and mobile clients talk to those.

One credential question remains open. If the deployment uses a personal key or a service account key that is scoped to the organization, requests have to identify a workspace by carrying its ID in the `anthropic-workspace-id` header. The key type should be settled before the first deploy.